Nested objects roughly double what a sample tool input adds to a Claude API prompt: about 200 tokens, compared with about 100 when the sample has only a few flat values. By those figures, a tool with two flat samples and one nested sample adds around 400 prompt tokens. The samples being counted are the entries of `input_examples`, the tool definition field that demonstrates to Claude how the tool is called.